A network that cannot reach the inference provider's model-list endpoint is the case for stopping Claude Desktop on 3P from auto-populating its model picker at launch. The administrator must then supply `inferenceModels`, the explicit model list, with full model IDs; a tier alias like `sonnet` depends on discovery and cannot be used. The boolean to turn off is `modelDiscoveryEnabled`, which dates from version 1.8089.0 and counts as on if left unset.